**What do I install and initialize before running the session memory compaction notebook, and which model does it use?**

The Claude Cookbook's "Session memory compaction" recipe (January 2026) is in Python and needs two packages, the Anthropic SDK and python-dotenv:

```
pip install -U anthropic python-dotenv
```

Its setup code then calls `load_dotenv()`, creates the client, and fixes the model name:

```python
import anthropic
from dotenv import load_dotenv

load_dotenv()
client = anthropic.Anthropic()
MODEL = "claude-sonnet-4-6"
```

So the recipe runs on `claude-sonnet-4-6`. You also need Python 3.11 or higher and an Anthropic API key. Inside a notebook, the install line is written as `%pip install -U anthropic python-dotenv`.